Claude Tag read-only mode's workspace rules cover Slack workspaces and Enterprise Grids. While the mode is on, an organization owner may make a new connection to a workspace or Grid. Using Claude in a Grid workspace for the first time is also allowed, and it sets that workspace up automatically. Adding a workspace of a connected Grid by hand is refused. The Claude Tag API is in beta and available to Claude Enterprise organizations only.